**Removing an uploaded skill from Claude entirely**

Getting rid of a custom skill (a workflow package you uploaded to Claude) can be reversed by uploading its file again. To remove one, open its details from your list in Customize > Skills and switch off the toggle in the upper right corner, which disables it. Beside that toggle is a "..." button. Choose "Delete" from it, then answer the confirmation prompt with "Delete" once more.